Priya, a platform engineer, notices that requests reaching her team's internal build service arrive already authenticated, and she wants to know which stored secret a colleague's new rule attaches to them. Until now she has been asking around in chat.

The Claude Compliance API answers this from its activity feed. An agent proxy rule decides what happens to a session's outbound requests that match it, and creating one records a `ccr_agent_proxy_rule_created` activity:

```
GET /v1/compliance/activities?activity_types[]=ccr_agent_proxy_rule_created
```

In each result, the optional `injected_credential_id` field names the managed credential that the rule adds to the requests it allows, in a form like "apc_01HX...". The field is unset when the rule adds no credential, so Priya's script has to tolerate a missing or null value. She matches the entry by `rule_id` and reads the credential ID from it.